**Q: Someone told me Claude Code added permission checks for Bash `< file` redirections and then rolled them back almost immediately. Is that true?**

That's accurate. Claude Code 2.1.232 made Bash input redirections (`< file`) permission-checked like their argument spellings, and it did so on all platforms. A file supplied by redirection got the same check as a file named as an argument.

Version 2.1.233 reverted the change, together with the 2.1.232 Bash permission changes for Cygwin-style symlinks on Windows. The 2.1.233 changelog entry said that "a narrower version will return in a later release".